Who owns your shell configuration file decides how you unblock the step that adds `~/.local/bin` to PATH for Claude Code. If the file is yours, the permission error means it is read-only, and granting yourself write access solves it:

```bash
chmod u+w ~/.zshrc
```

If it belongs to `root` or some other user, you need administrator rights to make it yours:

```bash
sudo chown $(whoami) ~/.zshrc
```

Replace `~/.zshrc` with whichever file the error mentioned. Once the file is writable, run your shell's two PATH commands a second time.